Retrieving existing presentation material into Claude is handled by a group of six tools. Two are named for presentations, `get-presentation` and `get-presentation-slides`. Three are named for templates: `get-template`, `get-template-slides-html` and `list-templates`. The last, `get-media`, is named for media. These retrieval tools appear in the tool list of Pitch, a presentation plugin in the Claude marketplace.